**Worked example: following one tool call through MCP**

Suppose an MCP (Model Context Protocol) server provides a tool that builds a large sales report, and Claude needs to call that tool to answer a user's question. The exchange between the MCP client and the MCP server consists entirely of JSON messages, as all MCP communication does.

**Step 1: the client asks.** Because Claude needs the tool, the client sends the server a Call Tool Request. This message belongs to the request-result category, in which messages always come in pairs, so the client now expects a result back.

**Step 2: the server works.** The server processes the request and runs the tool.

**Step 3: the server may report along the way.** Building the report takes a while, and MCP has message types suited to that situation. A Progress Notification gives updates on a long-running operation. A Logging Message Notification carries system log messages. Both are notifications, meaning one-way messages that inform about an event, so the client is not required to answer either of them.

**Step 4: the server answers.** When the tool has finished, the server responds with a Call Tool Result. This message contains the tool's output, which here is the finished report, and it completes the pair that the Call Tool Request opened.

Counting the messages shows both categories at work: one request, one matching result, and whatever notifications were sent about progress or logs. Only the request called for a reply.